Larger carts and more efficient seller operations were the results that Anthropic said enterprise customers had seen from commerce agents built on Claude. Those agents, already in production, came from the previous year's work with teams in retail, marketplaces, travel, entertainment and telecom. What they had in common was a simple design, with Claude running in an agent loop alongside a set of skills, tools and a strong eval suite. These claims appear in Anthropic's September 2, 2026 article "A guide to the anatomy of effective commerce agents."